# Four fixes that look right and aren't: self-hosted Claude Managed Agents 0.20.0

**"A short hostname stopped resolving, so I'll rename it everywhere."** On Docker Compose, upgrading from 0.17.0 or earlier, that's correct for only some names. If a dotless name such as `proxy` appears in an `issuer_url`, a vault credential, or a URL that an existing session uses, tokens and credentials depend on it. Keep the name and map it to its address under `extra_hosts` in `docker-compose.yml`, for `cma-server` and for any `cma-egress` service. Switch to the fully qualified form only for other dotless names of outside hosts.

**"I'll encode every `@` as `%40`."** An `@` after the host keeps the server from starting on an upgrade from 0.16.0 or earlier. Encoding is the fix in the server's `ANTHROPIC_BASE_URL`, its AWS endpoint, and a credential profile's `base_url`. An `issuer_url` is handled differently: get an address without an `@` from your identity provider.

**"The subagents pin the newest skill version, so `latest` on the coordinator matches."** Releases after 0.17.0 began comparing how the version is written. `latest` and the newest number count as different, and sessions don't start. Settle on one value, then point the coordinator to the updated subagents.

**"The upgrade worked, so the MCP cap can go."** On a deployment upgraded from 0.16.0 or earlier, `mcp.max_result_bytes` at `102400` keeps stored MCP results within the old 100 KiB limit. Without it, a larger result can be stored, and that result can end its session permanently if you later roll back. Two conditions must hold before you remove the setting: you're sure that you'll keep 0.20.0, and your servers have enough memory for results of up to 8 MiB.